**Does the advisor get the whole conversation, thinking included?**

*Long Claude API session, lots of tool results. I assume the advisor model sees everything the executor has.*

It sees most of it, but thinking is the part you can't count on. In the advisor tool (beta, header `advisor-tool-2026-03-01`), the executor is the model doing the task and the advisor is the higher-intelligence model that it consults. The transcript handed to the advisor includes your system prompt, the tool definitions, earlier turns and tool results, and whatever text the executor has written so far in the current turn. Don't rely on the executor's thinking blocks being visible to the advisor. If a plan exists only in thinking, it might never reach the advisor.